An operations analyst at a property-inspection software company handles the occasional downgrade by hand, while the engineering team wants to script the rest. Both need to switch off a customer's eligibility for the enhanced safeguards.

Claude Platform supports both routes for removing the Enterprise Frontier Safeguards (EFS) eligibility mark. The analyst opens the customer's user profile in the Claude Console and turns off **EFS eligible**. The engineers use the API. The instructions for that call are written for zero data retention (ZDR), but removing the mark for EFS takes the same request.

Two conditions hold on either route. The customer's traffic moves off EFS first, and the mark comes off after that. The mark also stays for any customer who will be served with ZDR, since it covers that program as well. Afterward, retrieving the profile and reading `programs.efs` shows the status.